A nightly inventory job at a software agency pulls the vault list from the Claude API. Marcus, who maintains it, notices that each response holds only 20 vaults, so the job makes many round trips. He wonders whether he can ask for 500 at once.

He can raise the number, but not that far. On the beta List Vaults endpoint, `GET /v1/vaults`, the optional query parameter `limit` sets the maximum number of vaults returned per page. It is an int32 number with a default of 20 and a maximum of 100.

```bash
curl "https://api.anthropic.com/v1/vaults?limit=100" \
    -H 'anthropic-version: 2026-10-21' \
    -H 'anthropic-beta: managed-agents-2026-04-01' \
    -H "Authorization: Bearer $ANTHROPIC_API_KEY"
```

With `limit=100`, pages can be five times larger than the default. Anything beyond 100 vaults still requires further requests through the `page` parameter.